Priya, a museum educator, deleted an email about her work-address Claude account before reading it properly. She remembers only that she has to make a decision, and she doesn't know where.

Her organization uses Claude Enterprise and has claimed its email domain, which means personal Claude accounts on that domain will close. The decision can be made inside the product. A banner sits at the top of Claude, both on the web and in Claude Desktop, with the title "Choose what happens to your personal data." Clicking "See options" on it lets her make her choice.

The banner shows in her personal account. If she has already joined the organization, it shows there as well, so she can reach it from either place.